A vendor of retail inventory software ships to two customers, one on Claude Models on Google Cloud (Google managed) and one on Microsoft Foundry (hosted on Anthropic). It wants cheaper stock summaries in both deployments.

Setting `output_config.effort` on the Messages API request does this. Effort controls how many tokens Claude spends, and lower levels trade some capability for speed and cost.

Both platforms list effort for the Messages API alone, with matching models: Claude Fable 5.2, Claude Mythos 5.2, Claude Fable 5.1, Claude Mythos 5.1, Claude Fable 5, Claude Mythos 5, Claude Opus 5.6, Claude Opus 5.5, Claude Opus 5, Claude Opus 4.8, Claude Opus 4.7, Claude Opus 4.6, Claude Opus 4.5, Claude Sonnet 5.6, Claude Sonnet 5.5, Claude Sonnet 5, Claude Sonnet 4.6 and Claude Haiku 5.5. The vendor can therefore choose one model from that list for both customers.